**`claude --version` after a native install**

The command `claude --version` confirms that a native installation of Claude Code worked. Wait for the installer to finish, keeping in mind that it displays no progress during the download. Then open a new terminal window and run:

```bash
claude --version
```

A working installation prints a version number. If the result is `command not found` or `not recognized` for `claude`, the PATH needs to be verified.